**Q: A coworker writes numbered steps into her Claude prompts, like "first brainstorm, then pick one". Isn't that just formatting? What does it actually do?**

It does more than format the prompt. Your coworker is using process steps, which are specific steps given to Claude to follow. They make Claude think through different options and considerations before it generates the final response. In a story prompt, for example, the steps "brainstorm 3 talents that would create dramatic tension" and "pick the most interesting talent" have Claude lay out alternatives and then choose among them. Process steps are one of two main ways to be specific with Claude. The other is quality guidelines, which list attributes of the output, such as its length.